**`cache_creation_input_tokens` on every call, `cache_read_input_tokens` on none**

`usage.cache_creation_input_tokens` and `usage.cache_read_input_tokens` on a `$.model.complete` result tell a Claude Code mod how many tokens it wrote to and read from the prompt cache. If the first field counts tokens on every call while the second never does, there are two possible explanations. The prefix, meaning the start of the request up to the cache breakpoint, may be different from one call to the next. Or the time between calls exceeds the TTL, which is five minutes after an entry's last use unless the user sets `subagentPromptCacheTtl` to `1h`.